**Long Claude conversation, and the user has just sent a new message. May I prune some of the older thinking blocks?**

You may, within limits, though sending them all is the recommended path. On a later user turn, the Claude API decides per model whether to keep or strip earlier thinking blocks, and it bills only for those it keeps.

If you still want to trim, two conditions apply. You must be outside a tool loop, since returning tool results requires every thinking block of the turn in progress. You also can't remove a block that sits between two blocks you keep. With thinking from turns one, two and three, dropping only turn two's block isn't allowed.